The stale as-of data flag in the alts-brief skill, part of Anthropic's Claude for Financial Advisors plugin, rests on the skill's observation that private-fund net asset values (NAVs) typically lag a full quarter. Claude is told to flag any position whose as-of date is older than about 100 days. The aim is for the advisor to understand that the number isn't current, rather than conclude that nothing has changed in the fund.